After rolling out Claude Enterprise, a security operations manager at a construction firm sent a company-wide email with usage tips. She has no idea whether anyone followed it, what data people share with Claude, or whether an account is behaving oddly.

Palo Alto Networks offers an integration with the Claude Compliance API for these questions. It lets organizations understand what data is being shared with Claude, detect sensitive content and policy violations, identify threats and anomalous behavior, and guide users toward safer AI usage. For Claude Enterprise, the Compliance API exposes chats, uploaded files, projects, and activity feed events; for Claude Platform, conversation content is not available.

She asks the Primary Owner to enable the API from Organization settings > API and to create an access key under Keys. The Palo Alto Networks setup guide then explains how to connect the instance to the security platform.